**Q: What sorts of GL-versus-subledger mismatches does break-trace show examples for?**

The break-trace skill in the GL Reconciler plugin of Anthropic's anthropics/financial-services repository gives four sample root-cause statements for breaks between the general ledger (GL) and the subledger:

- **Timing break:** the GL posted on settle date (T+2) while the subledger posted on trade date, so it will clear on 2026-05-07.
- **FX break:** the subledger used the WM/R 4pm rate and the GL used Bloomberg close, a break of 12 bps on the base amount.
- **Mapping break:** security ABC123 maps to GL account 11420 in the mapping table, but the subledger fed 11410, so it is raised to reference-data.
- **Duplicate post:** the subledger posted the trade twice (trade ids 88412 and 88419), so 88419 is suppressed.